**Q: I'd love to help keep the MCP Discord civil. Is there a role for that, and do I have to be a Maintainer first?**

The role you want is Community Moderator, and you don't need to be a Maintainer. In the Model Context Protocol project it runs as a parallel track on the Contributor Ladder, and the prerequisite is Member status, meaning you are an established, active contributor who has been sponsored and approved after at least 2-3 months of participation. Community Moderators enforce the Code of Conduct and handle incidents. To do that, they are given moderation tools on Discord and on GitHub Discussions. Community work and moderation also count equally with code toward every role on the ladder.